**Three cycles by default, twenty at most**

Three eval→revision cycles are the default before giving up on an outcome defined in a deployment's initial events, and no more than 20 are allowed. A deployment here is a configured instance of an agent, and its initial events go to each session just after creation. The Terraform attribute reporting the cycle count is `max_iterations`, found under `initial_events.user_define_outcome` in the `anthropic_beta_deployment` data source of the `anthropics/anthropic` provider, where it is read-only.

```text
initial_events
  user_define_outcome
    max_iterations   (Number, default 3, max 20)
```